A Microsoft Graph PATCH that writes a Claude Office add-in extension attribute on a user is silent when it succeeds: it returns 204 with an empty body. Graph reads are immediately consistent with the write, so the value can be checked right away with a GET that selects the attribute, where `<upn>` identifies the user and `<key>` is the attribute name:

```bash
az rest --method GET --uri "https://graph.microsoft.com/v1.0/users/<upn>?\$select=extension_c2995f3111e74882b7a7ef9def0a0266_<key>"
```